Making a Claude Console organization findable by coworkers who sign up with a business email address takes two settings. First, an Admin picks the relevant domain from the organization's domains, shown at the top of the page, and clicks its toggle under Discoverable. Second, the Admin sets New member approval, located under User provisioning, to either "Approve automatically" or "Require admin approval." Both controls are on the Security page, and together they set up organization discovery. The feature is unavailable while single sign-on (SSO) is enabled.